`ca.crt` is the CA (certificate authority) certificate generated by Anthropic's mcp-tunnels plugin, a PEM file of about 1 KB at `<deployment-dir>/data/ca.crt`, by default `~/mcp-tunnel/data/ca.crt`. It is registered in the Claude Console from a browser, which is often on a different machine than the one running the stack. Only this certificate should leave the host, never `data/ca.key` or `data/tls.key`.